**Why a refresh token is not automatic in MCP authorization**

Giving every client a refresh token would overlook two things: what the client is capable of, and what security policies the Authorization Server enforces. Some clients cannot store such tokens securely or cannot use them at all. For that reason, unconditional issuance was considered and turned down for the Model Context Protocol (MCP). The decision is recorded among the alternative approaches in SEP-2207, the refresh token guidance proposal created on 2026-02-04.